**Q: My Claude Security job in GitHub Actions dies with HTTP 400. How should the API key be set up?**

Check whether the key is scoped. An unscoped Claude API key is not limited to one workspace, and it fails the Claude Security GitHub Action's job with HTTP 400. To scope a key, select the workspace in the key's form when you create it in the Claude Console.

The plugin's CI documentation recommends creating the key in a standalone workspace used for this job alone, with a monthly spend limit, rather than in the Default Workspace. Save the key as the repository secret `ANTHROPIC_API_KEY`, under **Settings** → **Secrets and variables** → **Actions**.